Staff at a regional hospital supplier keep asking Samuel, an owner of the company's Claude organization, how to make the skills they built available to everyone. So far they have been emailing him files.

The control he needs is the Publishing setting, which determines whether people in the organization can publish to Claude's directory. The directory is the unified place for finding skills, connectors, and plugins, and on Team and Enterprise plans it also shows what has been published to the organization.

Samuel goes to Organization settings > Plugins & skills and opens the "Policy" tab. To let people publish skills to the directory, he sets Publishing to Open or Requires review. Sharing with specific colleagues is handled separately, by Skill sharing.